Claude Tag read-only mode decides what happens when a person contradicts your pipeline, the scripts or Terraform configuration calling the Claude Tag API (beta, Claude Enterprise only). Say the pipeline turns Claude off in a channel and someone then turns Claude on in claude.ai. With the mode off, that manual change stays in effect until the pipeline sets the value again. With the mode on, claude.ai refuses the person's change.